**A contractor in our Claude Platform workspace wants to upload a tweaked version of one of our Agent Skills to experiment with. Uploading is harmless until we redeploy the app, isn't it?**

That depends on how your production requests refer to the Skill. A request that leaves out `version` runs the latest version of the Skill, and it makes no difference which workspace member uploaded that version. In that setup, the contractor's experiment changes what your production agents run as soon as it is uploaded, with no redeploy on your side. Before anyone uploads anything, check that every production request pins each Skill to a specific version. With pins in place, a new upload leaves live behavior alone until you choose to promote it.